An embedded Zoom meeting needs a place on the page to appear, so Zoom Meeting SDK Web Component View asks for a container when the client is initialized. That container is an `HTMLElement`, and it is the one option of `client.init()` that the partner-built Zoom plugin's Component View skill lists as required. The option is named `zoomAppRoot`.

```javascript
await client.init({ zoomAppRoot: element });
```